Claude, once given access to an HR team's tools and work, can help create four kinds of output. It builds documents and decks from the team's own templates, such as an onboarding plan, a policy update, or a leadership readout. It produces drafts that the people involved finish together, and work that follows the team's policies and templates. Routine requests, such as a quarterly survey readout, can be saved as skills, which are saved instructions the team can run again. Claude can prepare what a decision needs, while decisions about people stay with the HR team.